**Choosing how to rerun MCP tunnel setup on Helm**

What went wrong determines how you rerun setup for a Claude Enterprise MCP tunnel on Helm (release 3.0.0 or later for research preview tunnels; install name `mcp-tunnel` assumed):

- **Failed upgrade:** Keep the release and issue the identical `helm upgrade` again.
- **Failed first install:** When a failed revision 1 is all that `helm history mcp-tunnel -n mcp-tunnel` reports, use `helm uninstall mcp-tunnel -n mcp-tunnel` and reinstall the chart. The `mcp-tunnel` Secret survives.
- **Anything else:** Keep the release and apply the change.

In that last case, an install using your own certificate authority makes setup run by placing `--set setup.force=true` after `-f values.yaml`.